Anyone adding a skill in claude.ai or the Claude desktop app should take it only from a trusted source. A skill is a directory of instructions, scripts, and resources that Claude loads, and two dangers rank highest. In one, Claude is manipulated so that it executes actions nobody intended, which is called prompt injection. In the other, data leaks out through malicious package code or through injected prompts, which is called data exfiltration.